**What the IP allowlist Admin API does and doesn't control**

An IP allowlist is the set of address ranges from which an organization accepts traffic. While it is on, requests from other addresses are blocked. Anthropic's Admin API includes IP allowlist endpoints, currently in beta, so that the systems that manage an organization's networks can maintain those ranges. An office that moves to a new IP address is the typical case: the allowlist blocks that address until someone adds it, and an automated system can do the adding. The same endpoints serve for removing ranges that are no longer used and for reading the list in an audit.

There is no separate API list. The endpoints act on the list that appears on the settings page in the Claude Console or claude.ai. The on/off switch, however, is outside the API's reach. A person who manages the allowlist, such as an admin or owner, turns it on or off in settings.

The API does report the switch's position. Responses carry an `enforcement` object, which has this form when the allowlist is on:

```json
{
  "type": "enabled",
  "admin_access": { "type": "any_address" }
}
```

With the allowlist off, `enforcement` is just `{ "type": "disabled" }`. The `admin_access` object deserves a look before the first write, because it helps you confirm that there is a way back in after a bad change.

Because the feature is in beta, each request needs two headers: `anthropic-version` and `anthropic-beta: admin-ip-allowlist-2026-10-22`. The SDK and the `ant` CLI add the beta header for you. Code that calls the HTTP endpoints directly must set both headers on every request.